**Q: New Owner of a Claude Enterprise org here. What do I click to change who gets a plugin?**

You change the plugin's availability, the setting that controls whether members of a Claude Team or Enterprise organization see or receive it in claude.ai and Cowork:

1. In **Organization settings**, go to the **Inventory** tab of **Plugins & skills**, or to the **Plugins** page if your layout has that instead.
2. Open the menu at the end of the plugin's row.
3. Select **Default access**.
4. Choose **Not available**, **Available to install**, **Installed by default**, or **Required**.

Some menus word two of the values differently. If you see **Available** and **Added by default**, they mean **Available to install** and **Installed by default**.